# Worked example: why an allowed Artifact tool still prompted in Claude Code

Priya runs Claude Code in Manual mode and has an allow rule covering the `Artifact` tool. Artifacts are the live pages that Claude Code publishes to claude.ai. She knows that, depending on the permission mode, a new artifact published in response to a typed prompt can skip the permission prompt, while some publishes outside `bypassPermissions` mode need her approval (or the classifier's review in auto mode). She meets two such publishes in one session.

**First prompt.** Priya asks Claude to publish from an HTML file in a folder outside her working directories. Claude can't read that file without her approval, so Claude Code asks before publishing; in this situation it can also refuse the file. Her allow rule for `Artifact` doesn't count as approval. To let Claude read files there without approval, she runs `/add-dir` and adds the folder as a working directory. Passing `--add-dir` at launch does the same job.

**Second prompt.** Later she asks for a small wording change in an artifact whose file is part of her project. In Manual mode Claude can't edit a project file without approval, so Claude Code asks before publishing the change, allow rule or not, because the edit to the file is what needs her consent. The same holds in `acceptEdits` mode for any artifact file that Claude can't edit unapproved.

That prompt contains this sentence:

```text
Also makes 1 edit to that file on disk.
```

It tells her that Claude is changing the file and publishing in a single step. She approves, Claude Code publishes the page, and only afterward writes the change to her file.